**Allow Auto mode** (`autoModeEnabled`) is the setting that administrators of Claude Desktop on 3P turn off if their provider, such as Google Cloud's Agent Platform, doesn't review actions for a model their users need by the time Claude Code's built-in safety check ends on February 16, 2027. Turning it off removes Auto mode from the Claude tab and the Code tab. The removal takes effect once each user quits and reopens Claude Desktop.